**Q: We have about 800 staff. Since Claude for Teachers is free, seats are unlimited, right?**

They aren't unlimited. A Claude for Teachers school or district organization starts with a limit of 500 seats, which is short of your 800. To ask for more, go to Organization settings > Members and click "Request more seats." Do this before you start the account migration, the process that brings existing Claude accounts on your email domain into the organization. You should have enough seats for everyone you expect to migrate before that process begins.